Step 2 of the `estate-and-tax-brief` skill in Anthropic's Claude for Financial Advisors plugin has Claude pull a household's estate plan from the estate platform, for example Wealth.com. The pull covers the plan structure (trusts by name and type, such as a revocable living trust or an ILIT, what each is supposed to hold, and who inherits what), the key documents, problems internal to those documents, and the balance sheet. Intent must come from the plan as the platform reports it, never from what a plan of that kind usually says.